**What the Pull request, Release, and Issue events cover**

Each GitHub event category on a Claude Code cloud scheduled task (a saved prompt, repositories, and connectors that run automatically, in research preview) responds to its own set of actions. The Pull request event fires when a PR is opened, closed, assigned, labeled, synchronized, or otherwise updated. The Release event fires when a release is created, published, edited, or deleted. The Issue event fires when an issue is opened, edited, closed, reopened, labeled, assigned, or otherwise updated. A trigger can use a single action from a category or all of them.